Suggested edits, version history and shared knowledge bases were patterns for humans working together, and on one account they turn out to be critical when agents and humans collaborate as well. The reasoning is that agents feel one-to-one right now, while using them across a team brings in approval processes, which makes collaboration the real difficulty of deploying agents at scale. Notion product manager Eric Liu made this argument to Anthropic while discussing Notion's work with Claude Managed Agents.